Prompt caching through `cache_control` can be applied to the results of tools run by the tool runner, the beta helper in Claude's SDKs that executes tools and manages the request and response cycle. The marker pays off most when a tool returns a large amount of data, such as document search results, because later Claude API calls can then reuse the cached content. In Python, the marker is a key on a `tool_result` block:

```python
block["cache_control"] = {"type": "ephemeral"}
```

Support differs by SDK. The C# runner currently provides no hook to alter the `tool_result` block, and the Go and Java runners accept the marker only on inner content blocks.